**Short-lived, single-purpose credentials for remote Claude Code access**

Several credentials, rather than one, back the connection between a phone or browser and a locally running Claude Code session. All of them are short-lived, every one is limited to one purpose, and they expire on separate schedules. The messages themselves pass through the Anthropic API protected by TLS, matching what every other Claude Code session gets. These protections cover the connection used by Remote Control.